Old uploads can stay readable through a storage change on a self-hosted Claude Managed Agents server under two conditions: they were stored in a bucket, and the server hasn't lost access to it. So an operator who moves from one bucket to another should leave the first in place, along with the server's permissions on it, because the files aren't carried over. In the preview Files API this applies only to an earlier bucket. An earlier directory answers with `500` errors until the server uses it again.